**Four operational areas of the Eulerian Marketing Platform MCP compared**

The Eulerian Marketing Platform MCP, an integration that connects Claude to an Eulerian Technologies account, does more than answer questions about data. Its Claude marketplace listing describes four areas in which Claude manages settings or runs work in the account. They differ in the actions available and in the objects that those actions apply to.

| Area | What Claude can do | What it applies to |
|---|---|---|
| Collect and tracking configuration | Manage | The full tracking setup |
| Consent and cookie management (CMP) | Configure and query | Cookie consent rules, TCF v2 vendors and consent categories; the Cookiepedia database |
| Activation | Deploy, monitor, clone, estimate and troubleshoot | Activations, campaigns and activation errors |
| Data Warehouse (EDW) | Launch, schedule and monitor | EDW jobs and templated data exports |

Tracking configuration has the longest list of objects. It takes in campaigns, publishers, products, goals, funnels, profiles, sections, labels, custom parameters, websites and tracking hostnames, along with SEM accounts, campaigns and creatives.

The CMP area pairs configuration with a lookup. Rules, vendors and categories are configured, while Cookiepedia is queried for information about vendors and tools.

Activation divides into server-to-server (S2S) and tag management system (TMS) activations, which Claude deploys and monitors. The tool names run in parallel: `mcp_activation_s2s` and `mcp_activation_tms`, then `mcp_activation_s2s_estimate` and `mcp_activation_tms_estimate`, then `mcp_activation_s2s_order` and `mcp_activation_tms_order`. A seventh tool, `mcp_activation_runtimeerror`, has neither S2S nor TMS in its name. Cloning and estimating apply to campaigns, and troubleshooting applies to activation errors.

Monitoring appears in both activation and the Data Warehouse, and the EDW area adds scheduling for its jobs and templated exports.